A skill version can be removed, a session resource can be deleted, and an agent can be archived on Claude Platform on AWS without any IAM action whose name begins with `Delete`. The permissions involved are `UpdateSkill`, `UpdateSession` and `ArchiveAgent`, in that order. A team hoping to prevent these removals with one wildcard will find that all three operations stay permitted under a policy denying `aws-external-anthropic:Delete*`.